Rule R8, "Scope and defaults," in the social studies reference of Anthropic's `k12-lesson-differentiation` skill governs what Claude does before generating tiered materials. If the teacher has not specified tier scope, Claude is to ask one combined question. It covers whether below / at / above grade-level tiers are the right three, and whether there are specific learner needs such as ELL students, IEP accommodations or reading levels. Where scope is already specified, the instruction is to apply defaults silently and proceed.